**If my Claude Code Interrupt hook is slow, am I stuck waiting before I can type again? Also, it sometimes doesn't run at all, which puzzles me.**

You aren't stuck. The `Interrupt` hook, which runs when an interrupt ends Claude's turn in the main conversation (Claude Code v2.1.335 or later), doesn't hold up your input: you can submit your next prompt while it is still going. Its `timeout` defaults to 30 seconds.

As for the missing runs, two situations skip the hook. It doesn't run while Claude Code is exiting, and it doesn't run when you cut the turn short by pressing `Ctrl+Enter` to send queued messages. If your gaps line up with either case, the hook is behaving as designed.